Priya maintains a tutoring app built on the Claude API. Late one evening requests start failing, and she can't tell whether her latest deploy broke something or whether the trouble is on Anthropic's side. Her makeshift test is to message friends at other companies and ask if their calls are failing too.

Anthropic's status page gives her a direct place to look. Platform status is always available there, so she can check it during an outage at any hour.

If she still needs help after looking, she can log in to the Claude Console, click her initials or name in the lower left corner, and select "Get help." That opens the support messenger, where Fin, Anthropic's AI support bot, answers first. As a Console Admin she also has access to the Product Support team, and Fin passes along issues that need further investigation.